**Why Azure Key Vault access isn't scoped by `prefix`**

A self-hosted Claude Managed Agents server can write the secrets of vault credentials to Azure Key Vault. The block in the settings file looks much like those for other secret managers:

```yaml
secret_store:
  type: azure_key_vault
  vault_url: https://my-vault.vault.azure.net
  prefix: cma-server-prod--
```

`vault_url` locates the key vault, and `prefix` is the name prefix under which the server writes its secrets. The general rule for granting access is to give the server one identity and confine that identity to the prefix. Azure needs different handling, because an Azure role applies to an entire key vault and can't be narrowed to a prefix. A role assigned on a shared key vault would cover more than the names that begin with `cma-server-prod--`.

The boundary therefore has to be the key vault itself:

1. Set aside a key vault for this deployment alone. It must use Azure role-based access control.
2. In the release archive, open `iam/azure-key-vault-role.json` and replace `SUBSCRIPTION_ID`.
3. Create a custom role from that file.
4. On the key vault, assign the role to the identity that the server runs as.

The server signs in to Azure Key Vault with Microsoft Entra ID, as it does for Microsoft Foundry. For comparison, it reaches the AWS and Google Cloud secret managers with the authentication that it uses for inference.

Before you rely on the key vault, run `cma-server validate-store` against it. The command creates a test secret under the prefix, reads it, and removes it, all without starting the server. Success is a final line that says `pass` together with exit code `0`. Run it before the first start, and repeat it after any policy change.